In a swimming-pool maintenance chatbot, a "rescued" counter goes up every time the backup model is invoked after `claude-fable-5-2` declines. The owner notices conversations counted as rescued in which the customer still got no help.

Invoking the backup does not guarantee an answer. Under the Claude API's beta `fallbacks` parameter, which re-runs a policy-declined request on another model in the same call, the fallback model can refuse as well. A final response with `stop_reason: "refusal"` means the whole chain refused. The TypeScript code should credit `response.model` as the serving model only when a fallback ran and the stop reason is something other than `"refusal"`:

```typescript
const fallbackRan = (response.usage.iterations ?? []).some(
  (entry) => entry.type === "fallback_message",
);
if (fallbackRan && response.stop_reason !== "refusal") {
  console.log(`Served by ${response.model}`); // count as rescued
} else if (response.stop_reason === "refusal") {
  console.log("Refused, not rescued");
}
```